**What's inside a tool request from the Claude API, and who runs it?**

*I can see Claude asking for my date function, but the function never executes. What am I supposed to do with the request?*

For a function you wrote, your application does the running. Claude's request arrives as a tool use block with three useful attributes. If the block is stored in a Python variable named `tool_request`, then `tool_request.name` says which tool Claude wants, `tool_request.input` holds the arguments, and `tool_request.id` identifies this request. Hand the first two to your own code, such as a `run_tool` function that you write:

```python
tool_output = run_tool(tool_request.name, tool_request.input)
```

Use `tool_request.id` afterward as the `tool_use_id` of the result block that you send back to Claude.